**An admin replaced my Claude API key with a personal one and said it's "scoped to the org." Does my Python code have to change?**

It needs one addition: the workspace ID. When the Anthropic Python SDK authenticates with a personal key or a service account key that is scoped to the organization, you should set the workspace ID in this request header:

```text
anthropic-workspace-id
```

The header's value is the ID of the workspace that the request is meant for. The Python SDK offers a per-request option for selecting the workspace, and the "Select a workspace" instructions on the Developer API keys page describe how to use it.